**One style guide, thousands of product descriptions**

*Every request in my Claude batch starts with our brand style guide, followed by a different product. Feels wasteful to send that guide again and again. Any feature for this?*

Prompt caching is the feature you want, and it works together with the Message Batches API. Your style guide is a shared prompt prefix, meaning the opening portion that all the requests have in common. Caching that prefix reduces both cost and latency across the batch.

Plan for partial benefit, though. Batch requests run asynchronously, possibly at the same time and in any order, so cache hits come on a best-effort basis. Some of your product requests may miss the cache.